`wait_20261101` is the type of the wait tool, which Claude calls to pause for a slow tool's result when using async tools on the Claude Messages API. You declare it as one entry in the request's `tools` array:

```json
{ "type": "wait_20261101", "name": "wait", "max_wait_seconds": 600 }
```

Two of these values are fixed: `type` is always `wait_20261101`, and `name` is always `wait`. The `max_wait_seconds` property is optional. Async tools need no beta header of their own.